A message from the research team lands in an administrator's queue on a Friday: they have hit their Claude spending ceiling and want it raised. His instinct is to approve it and clear the queue. On Claude Enterprise, a request to increase a spend cap, the ceiling on consumption, is meant to be a prompt to look and not an automatic yes. Before approving, he should confirm that the extra spend is justified and is not a symptom of something else. A symptom might be the most capable model running routine work at a high effort level because it is the default, or scheduled Cowork tasks that nobody still needs. The analytics dashboard shows spend by model, top consumers and where usage is climbing, which gives him a place to start looking.